`anthropic.BetaEnvironmentArchiveParams{}` is passed empty to `client.Beta.Environments.Archive`, after the context and the environment ID, in the Anthropic Go SDK. The call archives a Claude Managed Agents (beta) environment, which has two effects to remember: the environment is read-only afterwards, and the sessions that already use it continue. Deleting differs, as it is allowed only when no sessions reference the environment.

```go
_, err = client.Beta.Environments.Archive(ctx, environment.ID, anthropic.BetaEnvironmentArchiveParams{})
if err != nil {
    panic(err)
}
```